A regulatory specialist at a device startup spends his first week on every new product reading FDA guidance documents, trying to work out which class the device falls into and which regulatory route applies. He wants help with that groundwork before any protocol gets written.

The Clinical Trial Protocol Draft Generation demo skill for Claude includes this step. While working from the initial documentation about a medical device or investigational drug, the skill searches for relevant FDA guidances and uses them to determine the classification and the regulatory pathway. That search is one part of how it produces an initial phase 2 or 3 protocol draft. He can upload the `clinical-trial-protocol-skill` ZIP file in Claude.ai or install the skill in Claude Code. Because it is a sample skill, he should review its README.md file and customize it before use.